**Q: Is the official Claude package simply called `anthropic` in every registry?**

Only in three of them. The Python SDK on PyPI, the Ruby SDK on RubyGems, and the Rust SDK (in beta) on crates.io are all published as `anthropic`. The remaining five official Anthropic SDKs use other names:

| SDK | Package |
| --- | --- |
| TypeScript | `@anthropic-ai/sdk` (npm) |
| C# | `Anthropic` (NuGet) |
| Go | `github.com/anthropics/anthropic-sdk-go/v2` |
| Java | `com.anthropic:anthropic-java` |
| PHP | `anthropic-ai/sdk` (Packagist) |

Two of these are easy to confuse: the npm package for TypeScript begins with `@`, while the Packagist package for PHP does not. The NuGet name is capitalized.